To give a Zoom Meeting SDK app on Windows its Microsoft Visual C++ runtime, a developer copies four `msvcp140` files (`msvcp140.dll`, `msvcp140_1.dll`, `msvcp140_2.dll`, `msvcp140_codecvt_ids.dll`), two `vcruntime140` files (`vcruntime140.dll`, `vcruntime140_1.dll`), `concrt140.dll`, `vccorlib140.dll` and `ucrtbase.dll`. The set also includes `api-ms-win-core-*` DLLs, for example `api-ms-win-core-heap-l1-1-0.dll`, and `api-ms-win-crt-*` DLLs, for example `api-ms-win-crt-stdio-l1-1-0.dll`. This combination is the one the Zoom plugin's deployment guide (Anthropic's knowledge-work-plugins repository) specifies for the x64 architecture.